"No lever is free" is a rule for Claude API latency work, where a lever means a change intended to cut the wait. Three cases illustrate it. The seconds gained from caching can be too few to see. A display setting can push the first text later. A change to an agent loop can move seconds in either direction. A change counts as a win only after the project's eval shows quality held and a measurement shows the wait fell on that workload.